**Q: Sending a message with `ant`: do I need strict JSON with every key double-quoted? Escaping that in a shell is painful.**

Strict JSON isn't required. Structured flags in `ant`, the Claude Platform CLI, accept relaxed JSON or YAML, so unquoted keys are fine. `--message` is one of those flags. A complete request to `claude-opus-5-6` looks like this:

```sh
ant messages create \
  --max-tokens 1024 \
  --message '{role: user, content: "Hello, Claude"}' \
  --model claude-opus-5-6
```

Notice that `role` and `content` have no quotes around them, and neither does the value `user`. The whole message is wrapped in single quotes for the shell, which leaves the double quotes around `"Hello, Claude"` intact. The `--model` flag names the model, and `--max-tokens` is set to 1024 here.